# Glossary: five terms behind explicit breakpoints in Claude prompt caching

These terms describe how prompt caching in the Claude Messages API stores and reuses the start of a prompt.

**Prefix.** The part of a request that runs from its beginning up to a given content block. Prefixes are assembled in a fixed sequence: `tools` first, `system` second, `messages` last. The three levels form a hierarchy, and each one builds on those before it.

**Breakpoint.** A block that carries the `cache_control` parameter, for example:

```json
{
  "type": "text",
  "text": "You are a helpful assistant.",
  "cache_control": { "type": "ephemeral" }
}
```

**Cache write.** The storing of an entry, which happens at a breakpoint and nowhere else. One marked block produces exactly one entry. Positions earlier in the prompt get no entries of their own.

**Prefix hash.** The value that an entry consists of. It is cumulative: it covers the breakpoint block and everything ahead of it. An edit to the marked block, or to any block before it, gives the next request a different hash.

**Lookback.** The search that produces a cache read. The system first computes the hash at the breakpoint and looks for an entry that matches. Failing that, it steps backward block by block and tests the hash at each earlier position. It can succeed only where a prior request wrote an entry, and it never caches stable content that happens to sit behind the breakpoint. Each breakpoint gets a window of at most 20 positions, and the breakpoint itself is position one. When the window is exhausted without a match, the search ends, unless the request has another explicit breakpoint, in which case it resumes from there.